`client.beta.sessions.resources.add` attaches one more resource, such as an uploaded file, to a Claude Managed Agents session that is already open. In the Ruby SDK the session ID comes first as a positional argument, followed by the keywords `type: "file"` and `file_id:`. The call returns a resource object with an ID of its own, separate from the file ID and prefixed `sesrsc_`.

```ruby
resource = client.beta.sessions.resources.add(
  session.id,
  type: "file",
  file_id: file.id
)
puts resource.id # "sesrsc_01ABC..."
```